**One `configs` entry per web tool, one list per entry**

`configs` in the Claude Managed Agents toolset (beta header `managed-agents-2026-04-01`) holds a separate entry for `web_search` and for `web_fetch`, and a domain list belongs to the entry that it is written on. The two tools can therefore carry different restrictions inside the same agent. In this Python value, the search entry permits two sites and the fetch entry forbids one host:

```python
"configs": [
    {"name": "web_search", "allowed_domains": ["docs.example.com", "arxiv.org"]},
    {"name": "web_fetch", "blocked_domains": ["ads.example.com"]},
]
```